A profession changing more radically than any other, and a large supply of engineering problems at the edge of what large language models (LLMs) can do: these are the outcomes attributed to patent law's need for legal research and technical understanding at once. Patent practitioners must search millions of documents while understanding how novel inventions work. This assessment belongs to the description of a Code w/ Claude 2026 session, "Where code meets court: AI at the legal-technical frontier."